Knitters upload a photo, and a craft app on Claude Sonnet 5.5 turns it into a stitch chart through a tool that runs for minutes. The app already replies "still working" and delivers the chart afterwards. Its developer is comparing today's setup with a move to message threads, and one row of her table asks what is stored.

Async tools on the Claude Messages API, where a `tool_result` with `status: "running"` keeps a call open, are eligible for zero data retention (ZDR), with restrictions for Covered Models. Without a message thread, they add no storage of their own.

The other column differs. Message threads aren't ZDR eligible. When async tools run on a thread, the thread's own retention applies to the whole conversation, and calls that are still running are part of it.